A chat in the unified Claude experience follows the organization's **Content capture** checkboxes, the Cowork monitoring setting (Team and Enterprise plans) that chooses content for OpenTelemetry events, and not the per-device `otlpContentCapture` key. It can carry the selected content from its first message. Some of these chats, Incognito chats among them, send no events, so events shouldn't be relied on as a record of chats. The Compliance API serves that purpose and requires an Enterprise plan.